When a discounted cash flow (DCF) valuation yields an implied share price far lower than seems reasonable, four items deserve a look: whether the model has net debt versus net cash right, whether the weighted average cost of capital (WACC) is set too high, whether projections are overly conservative, and whether the terminal growth rate is too low. That checklist sits under "Implied price far too low" in TROUBLESHOOTING.md, the dcf-model skill's guide in Anthropic's anthropics/financial-services GitHub repository.